Priya leads support operations at an insurance company. Her team tags incoming tickets by hand, and a first attempt at asking Claude to tag them with a plain prompt got too many wrong. She wants a worked example that shows how to push accuracy higher.

The Claude Cookbook guide "Classification with Claude", by Garvan Doyle and published on May 19, 2024, covers this case. It builds a classifier that sorts insurance support tickets into 10 categories, and it raises accuracy from 70% to 95%+ in stages. Three techniques are combined progressively: prompt engineering (careful design of the prompt), retrieval-augmented generation or RAG (adding similar labeled examples to the prompt), and chain-of-thought reasoning. The guide's code uses Python with the `anthropic` package and the model `claude-haiku-5-5`. Its tickets and labels are synthetic, so Priya should measure accuracy on her own tickets.